**Every refusal has a category, correct? I'm writing a switch statement over the category values and planning no default case.**

Not correct, and that switch would miss real refusals. A Claude API refusal can map to no named category, and then `category` and `explanation` are both `null`. Sending the request again won't populate them, because a retry doesn't change that.

Make `stop_reason` the thing you branch on, and have wording of your own ready for the user. In Python:

```python
if response.stop_reason == "refusal":
    print("We couldn't get an answer to that request.")
```

You can still use the category for logging or finer handling when it has a value. The decision that a refusal happened, and the message you display, shouldn't depend on it.